**Canvas and Claude at a university**

*Our campus runs its courses on Canvas. Is there an education version of Claude that integrates with it, and what does it include on the data side?*

Claude for Education is the offering you're describing. It includes Canvas LTI integration, which is how it ties into Canvas, and it includes FERPA-compliant data controls. For the people running the rollout, Claude for Education also comes with an admin deployment guide and end-user FAQs. It sits among Claude's industry solutions, the specialized resources and connectors for regulated and vertical industries, next to Claude for Financial Services, Claude for Life Sciences and Claude for Nonprofits.